**Briefing: Smaller Downloads, Lower Memory Use and Faster Startup in Claude Code**

An entry in Anthropic's changelog titled "Claude Code's native downloads are smaller, and it uses less memory" describes three changes to the Claude Code command-line interface (CLI). The entry lists its surface as CLI and its department as Engineering. Each change affects a different stage of using the tool: fetching it, launching it and running it.

**Fetching.** Claude Code's native binary, the executable program itself, is now compressed with zstd, a compression format. As a result, Anthropic announced, both native install downloads and auto-update downloads fell from about 340 MB to about 75 MB. Those figures are given for Linux x64.

**Launching.** According to the changelog, the CLI also starts faster. Setting up the sandbox and setting up MCP (the Model Context Protocol) no longer hold up the first frame, meaning the first screen that the program draws in the terminal. The entry states that startup is faster but gives no timing.

**Running.** Claude Code loads code on demand, when it is needed, instead of keeping the whole bundle in memory. Anthropic puts the saving at roughly 40 to 70 MB of memory per session.

The three improvements have separate causes. Compression explains the smaller download, on-demand loading explains the lower memory use, and the removal of sandbox and MCP setup as a blocker for the first frame explains the quicker start.